**From values to code: registering GitHub Actions as a federation issuer in Python**

Before JWTs from GitHub Actions can mint tokens on Claude Platform, the organization has to know GitHub as an identity provider. Workload Identity Federation (WIF) records this in a federation issuer, an object with an `fdis_` ID that registers an OIDC provider. The Admin API takes three values for it: a `name`, an `issuer_url`, and a `jwks` setting that says how Anthropic fetches the provider's signing keys.

For GitHub Actions, the issuer URL is `https://token.actions.githubusercontent.com`, and the keys come through discovery. With an `org:admin` access token in place, the Python SDK call is:

```python
import anthropic

client = anthropic.Anthropic()

issuer = client.organization.federation.issuers.create(
    name="github-actions",
    issuer_url="https://token.actions.githubusercontent.com",
    jwks={"type": "discovery"},
)
print(issuer.id, issuer.name, issuer.issuer_url)
```

Listing confirms that the registration exists. The result of `list` goes straight into a `for` loop:

```python
for item in client.organization.federation.issuers.list(limit=20):
    print(f"{item.id}: {item.name}")
```

Archiving has a different calling style. `create` takes keyword arguments, while `archive` takes the ID as a positional string and returns an object that carries `id` and `archived_at`:

```python
archived = client.organization.federation.issuers.archive(
    "fdis_01ABCDEFabcdef0123456789XY"
)
print(archived.id, archived.archived_at)
```

Service accounts follow the same three shapes. On `client.organization.service_accounts`, `create(...)` takes keywords, `list(limit=20)` is iterated, and `archive` receives a `svac_` ID positionally.

The issuer only registers the provider. A separate federation rule (`fdrl_...`) binds the issuer to a service account and sets the match conditions that a JWT must satisfy.